At four points in a Claude session, one marketplace plugin has a hook that runs. The start of the session triggers `SessionStart`, and submitting a prompt triggers `UserPromptSubmit`. The moment before a tool call belongs to `PreToolUse`, while the end of Claude's response belongs to `Stop`. These four hooks are included in the Automation Anywhere Code plugin.